**Posting and updating rules in the On-Call Kit's weather report routine**

The weather report routine of the On-Call Kit (anthropics/oncall-kit) gives Claude two outputs with different rules. A channel post happens only when one of the weather skill's gates, its conditions for posting, fires. The report, which is a canvas or a repo file, is updated on every full cycle whether or not a gate fired. In `templates/routines.md` the instruction reads:

```
Post
to this channel only when one of the skill's gates fires; update the
{{report canvas / repo file}} every full cycle regardless.
```